`context.callAgent(options)` lets a listener script in the TypeScript email-agent demo of Anthropic's claude-agent-sdk-demos repository send a prompt to Claude. It builds a client from the `@anthropic-ai/sdk` package, reads the key from the `ANTHROPIC_API_KEY` environment variable, and sends `options.prompt` as one user message with `max_tokens: 4096`.

```typescript
const Anthropic = require("@anthropic-ai/sdk");
const anthropic = new Anthropic({
  apiKey: process.env.ANTHROPIC_API_KEY
});

const response = await anthropic.messages.create({
  model,
  max_tokens: 4096,
  messages: [{ role: "user", content: options.prompt }],
  // tools and tool_choice omitted here
});
```